Omar is running a long incident at a travel booking site. Support wants wording for customers, an executive wants a summary, and he fears automatic updates will flood the channel or state things nobody confirmed.

The `incident-sitrep` skill in Anthropic's claude-tag-oncall plugin posts situation reports in two ways. When someone asks, it replies in the thread. On a schedule, it posts top-level at a sparse cadence, hourly or slower, until the incident is resolved. Omar can start that with "every hour until resolved".

Its facts come only from the people in the channel and Claude's own reads. Customer, exec and support versions come out for a person to review and send, so Omar or a colleague checks each one before it reaches its audience.